A film-production scheduler has to run in the studio's cloud account, and its developer would like to pair Claude Mythos Preview with a reasoning allowance of 16,000 tokens for complicated shooting calendars.

That allowance is extended thinking, requested on the Messages API with `thinking.type: "enabled"` and `budget_tokens`. For Claude Mythos Preview, it is listed in one place only: the Claude API, where its status is available. The model doesn't appear in the extended thinking lists for Amazon Bedrock, Claude Platform on AWS, Google Cloud or Microsoft Foundry.

The developer has two routes that keep a budget. She can call `claude-mythos-preview` on the Claude API, with `max_tokens` larger than 16,000. Or she can stay in the cloud account and use Claude Haiku 4.5, for which the feature is available on all of those platforms. Extended thinking is legacy, so adaptive thinking is preferred on any model that accepts both.